**Q: We show "thinking..." until Claude's answer arrives. I'd love to tell people what the agent is actually doing. Can the Messages API give me that any earlier?**

Yes, if you stream. With streaming, the Messages API delivers Claude's response to your code piece by piece, before the response is finished. Suppose an employee asks a support agent, "What's the status of the pump station job?" Without streaming, the screen stays on a generic "thinking..." until the answer comes. With streaming, your code learns which tool Claude chose as soon as Claude picks it, so the screen can switch to "Looking up project..." at that moment.